Priya runs the platform team at a logistics company, and several groups there send traffic to Claude through the Messages API. Before approving a new batch of work, she wants to see, from a program, what caps apply to the organization as a whole.

The Claude API's beta organization reference has an endpoint for this, called List Organization Rate Limits. It is an HTTP GET request:

```
GET /v1/organizations/rate_limits
```

The endpoint lists the Messages API rate limits for your organization, which is the question Priya is asking. Two details matter when she writes it down for her team. The path uses the plural `organizations`, and `rate_limits` is spelled with an underscore. The endpoint is documented under the beta part of the API reference, and its stated scope is Messages API limits at the organization level.